`fba-inbound-management` is a skill in the Amazon Selling Partner plugin, the beta Claude marketplace plugin that connects a Seller Central account to Claude. As the marketplace page describes it, the skill guides a seller end-to-end through sending inventory to Amazon's fulfillment network. The steps it covers include creating an inbound plan, packing, placement, transportation, delivery windows and shipment confirmation.